**`updated_at.*` filters on `GET /v1/compliance/apps/sessions/remote`**

`updated_at.gte` and `updated_at.gt` select remote sessions (cloud sessions such as Cowork on the web) by activity time in the Claude Compliance API, for Claude Enterprise organizations only. They work only alongside `order_by=updated_at`, and that order permits just one more filter, `organization_ids[]`. Breaking either rule returns a 400. On the first page, the bound must fall within the last 30 days. Requests in this order also have a rate limit of their own.